If a secrets tool manages the connect token for your Helm-installed Claude Enterprise MCP tunnel, a leak doesn't call for a new Kubernetes Secret. The current Secret stays, the tool puts the replacement token in it, and you verify that the write happened. The leaked token must never go back in. The pods then need a restart, which you trigger by applying any new value for `tunnel.tokenVersion`. Wait until the old pods are gone and each new pod is Ready.